**Listing document IDs as JSON from an MCP server**

Suppose a Model Context Protocol (MCP) server keeps documents in `docs`, keyed by ID, and a client wants to see every available ID. The address for that list never changes, so a static URI such as `docs://documents` is enough. With the MCP Python SDK, the code is:

```python
@mcp.resource("docs://documents", mime_type="application/json")
def list_docs() -> list[str]:
    return list(docs.keys())
```

The function hands back a list of strings labeled as JSON. Since the URI has no parameters, this is a direct resource.